**The two delta type values in Claude Managed Agents on Amazon Bedrock**

Two string values, `"agent.thinking"` and `"agent.message"`, make up the full set of delta types in the beta Claude Managed Agents API for Amazon Bedrock. A value of this kind is always one or the other. The API gives this pair of options the type name `BetaManagedAgentsBedrockDeltaType`, which appears among the session types.

```
"agent.message"
"agent.thinking"
```